**Teammate model selection order**

Teammate model selection in Claude Code agent teams (experimental) takes the first of these that applies:

1. The model your spawn prompt names for that teammate.
2. For a teammate spawned from a subagent definition, the definition's `model`; `inherit` selects the lead's model.
3. `CLAUDE_CODE_SUBAGENT_MODEL`, when set to anything other than `inherit`.
4. The lead's current model.

An installed mod that sets a model in its `agent.spawn` hook takes the place of the first item. `CLAUDE_CODE_SUBAGENT_MODEL_FORCE=1` (v2.1.257 or later) removes the first two items.